To find out how many Claude tokens a file holds using Python, read the file into a string and wrap that string in a message whose role is `user`. A plain string is wrapped the same way. The Anthropic Python SDK method that accepts the message list, together with a model ID such as `claude-opus-5-6`, is `messages.count_tokens`.

```python
from anthropic import Anthropic

client = Anthropic()
text = open("CLAUDE.md").read()
resp = client.messages.count_tokens(
    model="claude-opus-5-6",
    messages=[{"role": "user", "content": text}],
)
print(resp.input_tokens)
```